**Resuming an Agent SDK session on another host (Python)**

For a session started on one machine to be resumed on another, its transcript can be mirrored to an external backend. In the Python Agent SDK, that happens when a `SessionStore` is passed as the `session_store` option of `ClaudeAgentOptions`. During resume materialization, every call to the store's `load()` and `list_subkeys()` has 60 seconds by default. That per-call limit is `load_timeout_ms`, whose default value is `60000` milliseconds.

```python
options = ClaudeAgentOptions(
    resume=session_id,
    session_store=shared_store,
    load_timeout_ms=120000,
)
```